**Q: I've been hunting for a pause method in the SDK, and `ant` doesn't seem to have one either. Which method am I missing? This is for a self-hosted Claude Managed Agents server.**

You aren't missing one. Neither the SDK nor the `ant` CLI has a method for pausing an agent, so you pause and unpause with plain HTTP requests to your server. A pause, which interrupts the agent's running sessions and refuses new work, is a POST like this one, shown with the server API key:

```bash
curl "$ANTHROPIC_BASE_URL/v1/agents/agent_local_011CYm1BLqPXpQRk5khsSXrs/pause" \
  -sS \
  --fail-with-body \
  -X POST \
  -H "x-api-key: $ANTHROPIC_API_KEY" \
  -H "anthropic-version: 2026-10-21" \
  -H "anthropic-beta: managed-agents-2026-04-01"
```

Replace the ID in the path with your agent's. The SDK is still useful afterward: in Python, `client.beta.agents.retrieve` fetches the agent so you can check its status.